**The four settings of a threshold compaction edit**

Threshold compaction is a beta feature of the Claude Messages API in which the API summarizes older conversation context partway through an ordinary request, once input tokens reach a threshold. A request opts in with the beta header `compact-2026-01-12` and an entry in `context_management.edits`. That entry accepts four parameters.

The first, `type`, is a required string and must be `"compact_20260112"`. It is the only parameter without a default.

The second, `trigger`, is an object that decides when summarization begins. Left unset, it is `{"type": "input_tokens", "value": 150000}`. No trigger type other than `input_tokens` is supported, and `value` cannot be lower than 50,000 tokens.

The third, `pause_after_compaction`, is a boolean that defaults to `false`. When it is `true`, the API stops after generating the summary, which gives the application a chance to add content blocks before the response continues. Typical additions are recent messages that should survive compaction or messages carrying instructions.

The fourth, `instructions`, is a string that defaults to `null` (the C# and Go SDKs spell it `Instructions`). It supplies a custom summarization prompt. A custom prompt is not appended to the built-in one: it takes its place entirely.

When `instructions` is left at `null`, the API uses a default prompt, and that prompt differs from model to model. All of the defaults share a goal and a format. Each tells Claude to put, inside `<summary></summary>` tags, the information needed to carry on with the task in a future context window. One of them asks Claude to write down anything helpful, "including the state, next steps, learnings etc."